**`client.Messages.Create` in C# for Bedrock's US regional endpoint**

`client.Messages.Create` is the awaited method that sends a `MessageCreateParams` object to Claude on Amazon Bedrock (`bedrock-runtime`) in the Anthropic C# SDK. The object sets `Model`, `MaxTokens` and `Messages`, and a `us.` model ID makes the call US regional. The file imports `Anthropic.Bedrock` and `Anthropic.Models.Messages`. Models numbered 4.6 or lower do not support API version `2026-10-21` on Bedrock, so keep the SDK pinned to a version from before that default.

```csharp
using Anthropic.Bedrock;
using Anthropic.Models.Messages;

AnthropicBedrockClient client = new(
    await AnthropicBedrockCredentialsHelper.FromEnv()
    ?? throw new InvalidOperationException("AWS credentials not configured.")
);

var response = await client.Messages.Create(new MessageCreateParams
{
    Model = "us.anthropic.claude-opus-4-6-v1",
    MaxTokens = 256,
    Messages = [new() { Role = Role.User, Content = "Hello, world" }],
});
```